**`Unsupported result type 'task' for tools/call`**

This tool error is what a Claude Code tool call fails with when a Model Context Protocol (MCP) server answers with a task that Claude Code can't accept. A task is a handle for long-running work that Claude Code polls later. The error appears when the `tools/call` request didn't carry the tasks extension, `io.modelcontextprotocol/tasks`, and the server replied with a task anyway. It also appears when the reply has no `taskId`, or when it has no valid `status`. Server authors avoid it by checking each request for the extension before returning a task.